**Why is my token endpoint hit on every request?**

*I raised our token lifetime to a week so Claude would stop hammering the token endpoint. Traffic didn't drop at all. Shouldn't longer tokens get cached longer?*

Only up to a day. In Claude Tag federated agent access, an access token whose `expires_in` is longer than one day isn't cached, so every request goes to your authorization server's token endpoint. The short end behaves similarly: when `expires_in` is missing or shorter than 5 minutes, the token is used for a single request. To get reuse, have your server return an `expires_in` between 5 minutes and 1 day. This is current behavior and may change.